Claude's pre-warming request doubles as a keep-alive for the 5-minute prompt cache, the default lifetime of a cached prompt prefix. It is a copy of the previous Messages API request with two edits: `max_tokens` becomes 0, and `stream` is dropped if it was set. The prefix must stay byte-for-byte identical. Sent while the entry is still live, the call refreshes the cache's lifetime, generates no output, and is billed at little more than a cache read. The API rejects it if the body has `thinking.type: "enabled"`, structured outputs, a forced tool choice, or the top-level `compaction` parameter.